Each change made when normalizing a company's financials has to be recorded with five things: what changed and why, a citation, the dollar impact in each year, an assessment of recurrence risk, and the arithmetic leading from the reported figure to the adjusted one. A document is cited by page number, a web source by URL, and MCP data by server reference. This record is the adjustment schedule that datapack-builder, a skill in the investment-banking plugin of anthropics/financial-services, requires.